**Q: I'm building an MCP server that emits PagerDuty-style incident events. How do I make the client wake the model and run my triage tool whenever one fires?**

Your server cannot force that. In SEP-3415, the Model Context Protocol (MCP) Events Extension (created 2026-10-05, status Final), events may trigger LLM reasoning, but the client decides whether to invoke the model in response to an event. The server has no control over that decision.

Events and tools compose at the application layer: an event arrives, the agent reasons about it, and it may call tools in response. The extension does not prescribe how events are wired to tools, so any link between your incident event and your triage tool belongs to the client application.